One customer of a shelf-auditing product reaches Claude through Microsoft Foundry, another through Amazon Bedrock, and a third through Google Cloud. The vendor needs to know whether store photos can be sent to Claude in all three setups.

Claude vision, the ability to send images to Claude, is stable on seven platforms: the Claude API, Claude Platform on AWS, Claude Models on Google Cloud (Anthropic managed), Microsoft Foundry, Amazon Bedrock, Amazon Bedrock (bedrock-runtime) and Claude Models on Google Cloud (Google managed).

The last three have restrictions. Both Amazon Bedrock platforms and the Google-managed platform take only base64 image sources, meaning the encoded image is embedded in the request body, and they have lower request size limits. The vendor should therefore send base64 to the Bedrock customer, and ask the Google Cloud customer whether the deployment is Anthropic managed or Google managed.